Coming from years of JavaScript, Thabo assumes his Python script for an astronomy club's stargazing tips will need asynchronous plumbing before it can ask an AI model anything.

The Claude API quickstart for the Anthropic Python SDK has none. In `quickstart.py`, a client made with `anthropic.Anthropic()` calls `client.messages.create` directly, with no `await`. Three keyword arguments describe the request: `model`, `max_tokens` and `messages`. Thabo keeps that shape and swaps in his own question:

```python
import anthropic

client = anthropic.Anthropic()

message = client.messages.create(
    model="claude-opus-5-6",
    max_tokens=1000,
    messages=[{"role": "user", "content": "Give three tips for a first night with a telescope."}],
)

for block in message.content:
    if block.type == "text":
        print(block.text)
```

He starts it with `python quickstart.py`. The loop walks through `message.content` and prints `block.text` wherever the block's `type` equals `"text"`.